**An approved list or a banned list, not both**

A camera rental shop's assistant reads lens specifications from links that customers share. The owner wants it to use only the manufacturer's site and support pages, and the developer has been pleading for that in the system prompt.

The Claude web fetch tool enforces this through domain filtering, with two mutually exclusive parameters. `allowed_domains` permits fetching only from the listed domains, while `blocked_domains` forbids the listed ones. A tool definition can use one or the other, but the two cannot be combined.

Since the shop trusts a short list, its Messages API tool definition uses the first:

```json
{
  "type": "web_fetch_20250910",
  "name": "web_fetch",
  "allowed_domains": ["example.com", "docs.example.com"]
}
```

Had it wanted to shut out a single site instead, it would send `"blocked_domains": ["private.example.com"]` alone. A filtered URL produces an error result with the code `url_not_allowed`.